**I'm deploying the SSH host allowlist by MDM. It's a Claude Desktop feature, so it goes in Desktop's device management policy, correct?**

It goes in Claude Code's policy instead. When you deliver `sshHostAllowlist`, `disableDesktopLocalSessions`, or `disableSshSavedPasswords` by MDM, use one of these locations, not Claude Desktop's own device management policy:

- macOS: the `com.anthropic.claudecode` domain
- Windows: `HKLM\SOFTWARE\Policies\ClaudeCode`

Watch for computers that have both a Claude Code MDM policy and a managed settings file. Put these three keys in the policy there, because where the policy sets any policy key, Desktop by default ignores these keys in the file. Claude Desktop v3.1623.0 or later reads them from both the computer and server-managed settings.